An environmental scientist opens a long conversation about water sampling results on his new laptop and types a follow-up question. A confirmation prompt appears where he expected an answer, and he considers starting a fresh chat.

There is no need to start over. The conversation came from a zip file that he exported from Claude Desktop on his old computer and imported on the new one, an optional Claude for Government feature that an administrator can turn on. To continue an imported chat, he sends his message as usual. The first time in each imported chat, Claude asks him to confirm, and he selects Trust and resume to continue. He will see the same prompt the first time he writes in any other chat that came over in the import.